A `fileSuggestion` command in Claude Code, which supplies `@` file path autocomplete, communicates over standard input and output. On stdin it receives JSON with a `query` field that holds what the user has typed so far:

```json
{"query": "src/comp"}
```

It prints newline-separated file paths to stdout, and Claude Code shows at most 15 of them:

```text
src/components/Button.tsx
src/components/Modal.tsx
src/components/Form.tsx
```